**Q: I record a lot of meetings with Plaud. Is there a way to get Claude to work with those recordings?**

Yes. The Claude marketplace lists a plugin called Plaud, at claude.com/marketplace/plugins/plaud. Its listing describes it in one line: "Search and extract insights from your Plaud recordings." The plugin connects your Plaud AI voice recordings to Claude, so Claude can work with material you have already recorded in Plaud. The listing page has an "Add to Claude" link, which opens in a new tab. Finding things across your recordings and pulling useful information out of them are the two jobs the listing puts first.